A staff scientist mentoring a new hire hears the objection that planning is time stolen from the bench. She looks for a clear statement of why it should come first. The Skill 9 Meta-Framework, which runs the full workflow of the scientific-problem-selection skill in Anthropic's bio-research plugin, takes a position on this: "The highest-leverage work in science is choosing the right problem."

Its reasoning is that a researcher's time is finite, and it claims that the investment in systematic planning "pays dividends for years." It also warns that an initial idea may need major revision, and says it is better to learn that now than after 2 years. The outcome it ranks as most important, above the documents the workflow produces, is confidence: knowing that one is working on a well-chosen problem with rigorous planning behind it.